**Two ways through a worklist in the single-agent-loop skill**

The single-agent-loop skill, in Anthropic's GitHub repository anthropics/single-agent-loop-kit, is used to audit subagents, choose which to fold, merge, keep or call as tools, fold one into a skill, or test whether a fold held up. It moves a system built on a router or orchestrator, in stages, toward one agent loop that loads skills and tools on demand. Each change on the worklist is scored as an eval variant, numbered by the order in which changes are made, so whichever change comes first is `v1`. What follows the comparison depends on the mode.

| | Default | Keep going while results are clean |
| --- | --- | --- |
| How it begins | It applies from the start | The person with a long worklist asks for it |
| Availability | Always | Never offered before the first change has had a full check-in |
| After a clean change | Claude ends its turn at the check-in | The check-in is written to `PLAN.md` and Claude moves on |
| Keep decision | The person's answer | A clean result counts as the person's keep |

A clean change is one that holds, with no task worse in any rep (repeated run of a task) and no route changed on a task the change should not touch. Claude returns to a normal stop the moment a task gets worse, such a route moves, a check is skipped or a run errors.

In the default mode, listing several steps in one request does not cancel the stops, and only the person's plain words do. At any stop, Claude begins nothing new that turn, reading included, and each answer settles only one stop. Surprises are reported under the check-in's Found heading. When no one is present to reply, the check-in is the last thing Claude writes.